`last_sync_read_sha`, on the Anthropic Terraform provider's `anthropic_beta_plugin_marketplace` data source, is the commit read by the last synchronization attempt that reached the marketplace's repository. It is reported whether or not the content was then accepted; `sync_status` gives the outcome of the most recent synchronization. An attempt that ends `failed_auth` or `failed_transient` leaves the value unchanged. It is null until an attempt has first read the repository, and also for a marketplace that is not synchronized from a repository.

```hcl
data "anthropic_beta_plugin_marketplace" "example" {
  marketplace_id = "marketplace_..."
}

output "read_commit" {
  value = data.anthropic_beta_plugin_marketplace.example.last_sync_read_sha
}
```